# Worked example: reviewing pull request 1234 with Claude Code ultrareview

Priya wants a deep check of pull request 1234 before merging it. The repository is hosted on `github.com`, and she has it open in Claude Code. She uses ultrareview, the research-preview feature in which a fleet of reviewer agents looks for bugs in a cloud sandbox.

**Connecting GitHub.** In PR mode, the sandbox clones the pull request from `github.com` itself, and her working tree is not uploaded. The clone uses the GitHub account connected to her Claude account, so that GitHub account must have read access to the repository. She links her GitHub CLI login to her Claude account:

```text
/web-setup
```

**Starting the review.** She passes the PR number:

```text
/code-review ultra 1234
```

Writing `#1234` or `PR 1234` would have worked equally well. So would pasting the pull request's URL, on the condition that the URL points to the repository in her current directory. Since ultrareview is available to her account, she could also have typed the alias `/ultrareview` in place of `/code-review ultra`.

**A second repository.** Later Priya moves to a project hosted on a GitHub Enterprise Server instance. PR mode doesn't apply there, because it needs a repository on `github.com`. With the branch she wants reviewed checked out locally, she leaves off the PR number:

```text
/code-review ultra
```

Ultrareview now reviews her local branch instead of a pull request.